Without the Admin role, a member of your organization sees neither link statuses nor the **Unlink** action on the User profiles page in the Claude Console. An Admin sees one of three labels per profile in the Claude Platform OAuth linked billing beta. If a connection to the customer's Claude organization is active, the label is **Linked**. If the connection existed and has ended, it is **Unlinked**. A profile that no customer has ever linked shows **Not linked**.